**Before and after: fixing a bug-repair plan that mixed environments**

A team gives Claude three tools. The bash tool (`bash_20250124`) has Claude request commands that the team's application runs in its own local shell. The text editor tool views and modifies text files for debugging, fixing and improving code. The code execution tool runs in Anthropic's sandboxed container.

**Before**

1. Patch `parser.py` in the local checkout.
2. Install dependencies with the code execution tool.
3. Run the tests with bash.
4. Save the work at the end of the day.

Step 2 is the flaw. The container and the local bash session are separate execution environments that share no state, so packages installed in the container do nothing for the tests in step 3. The prompt also never told Claude which environment was which.

**After**

1. State in the prompt that the repository lives in the local bash session and that the code execution container is a different place.
2. Patch `parser.py` with the text editor tool. Editing with one tool and requesting the run command with the other is how these two tools pair up.
3. Install and build the web front end through bash: `npm install && npm run build`.
4. Test through bash and measure coverage: `pytest && coverage report`.
5. After each passing run, commit through bash: `git status && git add . && git commit -m "message"`.

The commits in step 5 turn Git into a checkpoint-and-recovery mechanism, which suits long-running agent workflows: a later bad edit has a known good state to return to. Because the application executes whatever Claude requests, the local session stays in an isolated container or virtual machine, and commands are validated against an allowlist.